# Which Compliance API activity type answers the question?

The Claude Compliance API endpoint `GET /v1/compliance/activities` accepts an `activity_types[]` query parameter that filters the feed by type. It cannot be combined with `exclude_activity_types[]`. For example:

```
GET /v1/compliance/activities?activity_types[]=primary_owner_transferred
```

**Who holds the primary owner role now, and who held it before?** Filter on `primary_owner_transferred`, recorded when the role moves to another member of the organization. `previous_owner_id` is the tagged ID of the member who was primary owner before the transfer, and `new_owner_id` is the tagged ID of the member who became primary owner.

**Was a plugin updated?** Choose `claude_plugin_updated`. Its `plugin_id` and `plugin_name` fields identify the plugin when they are populated, but both are optional and may be null.

**Did a Claude project appear, get archived or get deleted?** Each step has its own type: `claude_project_created`, `claude_project_archived` and `claude_project_deleted`. Every one includes `claude_project_id`, such as "claude_proj_01HX...".

**Did auto-recharge change for an API prepaid organization?** `prepaid_auto_recharge_disabled` marks auto-recharge being disabled, and `prepaid_auto_recharge_updated` marks an update to its settings.

**Did auto-reload change for prepaid usage credit?** This has separate types that start with `prepaid_extra_usage_auto_reload_`. Pick `prepaid_extra_usage_auto_reload_enabled` when the feature was turned on, `prepaid_extra_usage_auto_reload_disabled` when it was turned off, and `prepaid_extra_usage_auto_reload_settings_updated` when its settings changed. Their schemas list only `type`, `actor`, `id`, `created_at`, `organization_id` and `organization_uuid`, so they do not report amounts.

Whichever filter applies, a page of results can hold fewer than `limit` activities while `has_more` is `true`. Keep paging until `has_more` is `false`.